Writing a unit test for the token forecaster in a 3D-printing troubleshooter, a developer wants a known set of numbers to check one assumption: that reasoning the user never sees drops out of the next request.

An example on Claude Opus 5.5, which keeps thinking from all earlier turns by default, shows the assumption failing:

| Request | Input tokens | Output tokens |
| --- | --- | --- |
| First | 64 | 505, of which 163 were hidden thinking |
| Follow-up | 583 | |

The first request's input and output add up to 569, and the follow-up's 583 input tokens cover all of that, hidden part included. On the Claude API a kept thinking block counts at the full length of the thinking, even when its `thinking` text is empty. The forecaster should carry those tokens forward as input.